**A note to a new teammate: which knobs move the thinking bill, and which only look like they do**

Welcome. You'll be tuning our Claude Opus 5.5 calls on the Claude API, which use thinking, the reasoning Claude performs ahead of its answer. Newcomers usually reach for the wrong setting first, so here is how the settings sort out.

The `display` value controls how much thinking text a response shows. It is a presentation choice, and every value yields an identical bill. `usage.output_tokens` includes the complete thinking, which is why that number won't line up with the words you can read in the response.

Summaries mislead in a similar way. Nobody is charged for writing the summary of the thinking, but a short summary doesn't imply a small charge. The full reasoning is billed as output when generated. If its block stays in the context for later turns, it is billed as input at that same full length.

Effort is a setting that does reduce spend. At a lower effort level, Claude thinks on fewer occasions and spends less time when it does. The risk is weaker results on hard tasks, so run our own prompts at several levels and compare before lowering it.

`max_tokens` is the real ceiling. It bounds thinking and text combined, so long reasoning leaves less room for the reply, and a tight value truncates the answer. In a tool loop, each request gets its own limit; the loop as a whole isn't bounded by it.

For the whole loop there is the task budget, which informs Claude how many tokens the agent loop has. Treat it as pacing guidance, since it is a target and usage isn't capped by it.